# Design note: logging block boundaries in a compaction-enabled stream

**Purpose.** A command-line tutor built with the Python SDK on `claude-opus-5-6` should log when each content block begins. It has threshold compaction switched on, the beta Messages API feature (`compact-2026-01-12`) that writes a summary of older context into a `compaction` block once input tokens reach the trigger.

**What the log can observe.** On a turn that compacts, the block shaped `{"type": "compaction", "content": "<summary text>"}` leads the response content, so its start event is logged before the start of a `text` block that follows. The summary's lifecycle is short: `content_block_start`, a single `content_block_delta` of type `compaction_delta` holding the complete summary, then `content_block_stop`.

**Decision 1: no summary buffer.** The summary has no intermediate streaming, unlike text blocks, so there are no fragments to join and no partial progress to report. The log records a start and a finish.

**Decision 2: two-level branching.** The handler checks `event.type` first, then `event.content_block.type` (`"compaction"` or `"text"`) for starts and `event.delta.type` (`"compaction_delta"` or `"text_delta"`) for deltas.

**Decision 3: history comes from the SDK.** The logger never assembles messages. After the loop, `stream.get_final_message()` supplies the accumulated message, and its `content` is stored as the assistant turn.

```python
with client.beta.messages.stream(
    betas=["compact-2026-01-12"],
    model="claude-opus-5-6",
    max_tokens=16000,
    messages=messages,
    context_management={"edits": [{"type": "compact_20260112"}]},
) as stream:
    for event in stream:
        match event.type:
            case "content_block_start":
                log.info("block started: %s", event.content_block.type)
            case "content_block_delta":
                match event.delta.type:
                    case "compaction_delta":
                        log.info("summary received")
                    case "text_delta":
                        print(event.delta.text, end="", flush=True)
    message = stream.get_final_message()
    messages.append({"role": "assistant", "content": message.content})
```

Here `client` is `anthropic.Anthropic()` and `log` is a standard Python logger.